Narrowing the filtered blocks of Claude's response to tool calls takes a type guard in a TypeScript loop that runs the beta browser toolset by hand. With `browser` as the driver:

```typescript
const calls = response.content.filter(
  (block): block is Anthropic.Beta.BetaToolUseBlock =>
    block.type === "tool_use" && block.toolset_name === browser.toolsetName
);
const results: Anthropic.Beta.BetaToolResultBlockParam[] = [];
```

The conversation array is declared as `Anthropic.Beta.BetaMessageParam[]`. For the Python version of the loop, the message and result types are `BetaMessageParam` and `BetaToolResultBlockParam`, imported from `anthropic.types.beta`.